The `model_breakdown` array in a Claude Code Analytics API record has one entry for each Claude model used. An entry contains `model`, the Claude model identifier; `tokens`, with `input`, `output`, `cache_read` and `cache_creation` counts for that model; and `estimated_cost`, whose amount is in cents USD.

```json
"model_breakdown": [
  {
    "model": "claude-opus-5-6",
    "tokens": {
      "input": 100000,
      "output": 35000,
      "cache_read": 10000,
      "cache_creation": 5000
    },
    "estimated_cost": {
      "currency": "USD",
      "amount": 113
    }
  }
]
```